**Both a host and an Owner's login may have been exposed. Do we run two separate procedures for our "This is a beta tunnel" MCP tunnel?** *Research preview in claude.ai, already archived, and Anthropic has been notified.*

One procedure handles both. To finish the leak response for a tunnel with that banner, follow only the first case that applies. The first case is a private key, cluster, or host that could be exposed, and it sends you to the response for a compromised MCP tunnel. That response also covers an Owner's account that could be exposed, so it fits your situation. The second case is for when an Owner's account could be exposed but no private key, cluster, or host could be: secure the account and check each tunnel.